**I heard that how much Claude gains from summarizing its own history depends a lot on which model you use. True?**

Anthropic's results on one benchmark bear that out. The technique is called compaction: Claude summarizes its past context in order to maintain continuity on long-horizon tasks. In its April 2026 article on agent harness design, Anthropic reported results on BrowseComp, an agentic search task. Sonnet 4.5 stayed flat at 43% regardless of the compaction budget it was given. With the same setup, Opus 4.5 scaled to 68% and Opus 4.6 reached 84%. Anthropic cited these figures as an example of Claude getting better, over several releases, at choosing what to remember.